An incident runbook for a grocery delivery service covers revoking credentials and restarting servers, but the line "who do we tell outside the company?" is blank for the connection between Claude and the routing backend.

That connection is an MCP tunnel in Claude Enterprise, and the answer is the service's Anthropic account team. Under the shared responsibility model, notifying that team is the organization's task, and suspicion of a compromise is the trigger.

The developer can list the cases beside the contact. Possible exposure of both the connect token and the setup token, of a private key, or of an Owner's account calls for the compromise response. So does a certificate authority (CA) on the tunnel's page that stays unexplained after an old CA has been ruled out. Exposure of one kind of token has its own leak response.